After twelve years at the company, staff engineer Beatriz has been added to nearly every team directory group. She signs in without trouble, but each request from Claude Code then fails with a `431` error, while a recent hire beside her works normally.

Her requests go through the company's Claude apps gateway, and a developer who belongs to many identity provider (IdP) groups can hit its limit on header size after sign-in. The gateway answers `431` when a request's headers total more than 256 KiB, or more than `limits.max_request_header_bytes` if the administrator has set that key. Gateway versions before v2.1.284 answer `431` above 16 KiB. Her administrator should therefore check the gateway version and that setting first, and have the IdP emit fewer groups if neither applies or the error continues.